Requests sent to Claude Platform on AWS are routed to a particular Claude workspace, and the workspace ID is the value that decides which one. Since no fallback exists, every client needs the ID, alongside the AWS region. A Python application that builds `AnthropicAWS()` with no arguments has the ID read from the environment, under the variable name `ANTHROPIC_AWS_WORKSPACE_ID`.